"How context affects Claude's performance and cost" is an entry in Claude Academy's AI Fluency collection. Its premise is that everything Claude knows about the world was either baked into the model during training or is part of the current context. It covers where Claude's answers come from, where a person might be using more tokens than expected (tokens being the unit in which Claude usage is measured), and how to be intentional about the tradeoff between cost and quality.